For a language-tutoring app, a Java developer wrote a small parser that digs through the raw JSON of every Claude Managed Agents event to work out whether it is the tutor talking, a tool running or the session stopping.

The Anthropic Java SDK makes that parser unnecessary. Each event from `client.beta().sessions().events().streamStreaming(session.id())` has checks that identify its kind: `isAgentMessage()`, `isAgentToolUse()`, `isAgentMcpToolUse()` (a call to a tool on an MCP server), `isSessionStatusIdle()`, `isSessionError()` and `isSessionStatusTerminated()`. After a check passes, an accessor returns the typed event: `asAgentMessage()`, `asAgentToolUse()`, `asAgentMcpToolUse()` or `asSessionStatusIdle()`. The typed event carries the fields of its kind, such as a tool's `name()` or an idle event's `stopReason()`.

```java
for (var event : stream) { // Java SDK 3.3.0+
    if (event.isAgentToolUse()) {
        System.out.println(event.asAgentToolUse().name());
    } else if (event.isSessionStatusIdle()) {
        if (!event.asSessionStatusIdle().stopReason().isRequiresAction()) break;
    } else if (event.isSessionStatusTerminated()) {
        break;
    }
}
```